**Our staff have asked for Cowork on their Macs. I've found the Claude Desktop installer, but I can't see a separate Cowork package to add to the rollout. What am I missing?**

Nothing is missing. Cowork is installed automatically when you download and install Claude Desktop for macOS, so you don't need a second installer for it.

For a company rollout, this means the package to prepare is Claude Desktop itself. It comes as a `.pkg` installer package, which is recommended for enterprise, or as a drag-and-drop `.dmg`. Administrators on Team or Enterprise plans can deploy Claude Desktop automatically and manage it centrally.